**Q: We're on Enterprise with custom roles. In Claude Code I type `/remote-control` and get "Remote Control is disabled by your organization's policy". What might I be missing?**

Check your role permissions. When an Enterprise organization controls your access through custom roles, Remote Control (continuing a local Claude Code session from claude.ai/code or the Claude mobile app) needs two permissions from your roles: the cloud sessions permission and the **Claude Code remote control** permission. Lacking either one produces this message:

```
Remote Control is disabled by your organization's policy
```

Ask an Owner to review your roles and add whichever is absent under **Organization settings > Roles** (claude.ai/admin-settings/roles). Separately, Enterprise plans require an Owner to have enabled the Remote Control toggle in the Claude Code admin settings.